**Q: A teammate was tidying up keys, and now our Compliance API export job fails with "API key has been deactivated." Can we get the old key back?**

That depends on what your teammate did. The Compliance API sends this 401 message, with the type `authentication_error`, in two situations: the key was disabled, or the key was deleted.

```text
API key has been deactivated.
```

A key that was only disabled can be re-enabled, after which you resend the request. Deletion is permanent: a deleted key cannot be restored, so you need to create a new key and switch the job over to it. The message reads the same in both cases, so find out which action was taken. Retrying before you fix the key will not help.